**Finance wants dollars and engineering wants token counts for our Claude organization. Is that one report or two?**

It's two endpoints of one API, Anthropic's Usage and Cost Analytics API, which is in beta. Finance should read `GET /v1/organizations/analytics/cost`, which reports spend in USD. Engineering should read `GET /v1/organizations/analytics/usage`, which reports token and request counts.

Because the API is in beta, each curl request to either endpoint has to carry this header, follow-up page requests included:

```
anthropic-beta: analytics-usage-cost-2026-08-24
```

You can skip that step when you use one of Anthropic's SDKs or the `ant` command-line tool, since they attach the header on their own. In the SDKs, the two endpoints sit under `client.beta.organization` as `.analytics.usage` and `.analytics.cost`.